**Q: One of our engineers belongs to two groups that each have a policy on the Claude apps gateway. I figured both sets of deny rules would stack, but one is being ignored. Bug?**

It's the default behavior. The `managed` block in `gateway.yaml` defines role-based access policies, keyed on identity provider (IdP) groups or email domain, and the Claude apps gateway evaluates them in order. By default it selects the first policy that matches and merges it onto the `match: {}` catch-all base. Someone who matches two role policies receives only the first, so the deny rules in the second never apply.

To apply every matching policy, down to the first `match: {}` policy, set `policy_mode: layered` beside `policies`. That mode requires Claude Code v2.1.316 or later on every gateway replica.